**A silent no-match in HubSpot search**

Values that silently match nothing in a HubSpot CRM search (`POST /crm/v3/objects/{type}/search`) can be a matter of letter case. The condition arises with string properties, where any list supplied as `values: [...]` has to be written in lowercase. The hubspot plugin in Anthropic's claude-tag-plugins repository warns about this in its hubspot-api skill, and the warning covers two filter operators: `IN` and `NOT_IN`.